Three weeks ago, a grocery wholesaler left one AI vendor for another, and it offers the new vendor, a supplier-email assistant, the same Google Cloud project to hold its Claude data bucket. The previous vendor's bucket setup lived there until the switch.

Under Enterprise Frontier Safeguards (EFS, in beta) on Claude Models on Google Cloud (Google managed), a project can hold EFS buckets for only one organization. A bucket that a platform sets on an end customer's user profile counts as the platform's, even though the end customer holds it. If another organization has had EFS buckets in the project within the last 33 days, the end customer should use a separate project. That other organization might be another platform's, as here, or the end customer's own. Three weeks is inside the 33 days, so the wholesaler puts the new bucket in a different project.